**What a long-running coding agent's input looks like**

After 25 or more tool calls, almost none of a coding request's input went uncached in a six-hour sample of production Claude API traffic: less than 1%, next to 7% newly written and 92% read back. Across the 14 days ending August 23, 2026, roughly 72% of coding agent-loop organization-days had at least 80% of their input tokens read rather than billed fresh. These are prompt caching figures for agent loops that had caching in use.